On his second day at an agency, Daniel is told that the team is evaluating Anthropic's hosted way of running agents, and that he should have a look before the planning meeting. He has access to the Claude Console but does not know what the feature is called or where to begin.

The feature is Claude Managed Agents, a suite of APIs for building and deploying agents at scale on Anthropic's infrastructure. It has its own section in the Claude Console, so Daniel should look there for Managed Agents. For the meeting, it helps him to know the basic model: developers define agents with tools, personas and capabilities, configure sandbox environments with packages and network controls, and start sessions, meaning individual runs, from their own application.